**Q: Am I right that Ctrl-C doesn't quit the computer-use-best-practices agent in Anthropic's claude-quickstarts, and that I can keep talking to it afterwards?**

Yes. Pressing Ctrl-C at any time interrupts the current turn and drops you to the `you >` prompt, where you can type a follow-up message. That same prompt appears on its own when a task runs its course: the agent loop of streaming a response, running the requested tool and printing usage repeats until the model stops calling tools, and then the session waits at `you >`. To leave the session, submit an empty line at the prompt. So if the agent starts typing into the wrong window, Ctrl-C stops the turn, and you can either correct it with a new message or exit.